An agency is handing a finished bike-share helper app for iOS 27 over to its client, and the handover form asks for the terms under which each bundled library is distributed. One line is still blank: the Swift package that lets the app's `LanguageModelSession` talk to Claude.

That package is Claude for Foundation Models, which makes Claude a server-side language model in Apple's Foundation Models framework. It is licensed under Apache 2.0, so that is the entry for the form. Its source is at https://github.com/anthropics/ClaudeForFoundationModels. Two further notes are useful to the client. The package is in beta, and its APIs might change during the beta. Separately from the code license, Claude usage is billed to the Anthropic account at standard API pricing, which requires an available credit balance or an active billing method.